A research lead at a consultancy wants one part of a larger job handled by a dedicated helper. That helper should have its own instructions, use only certain tools, and keep its working material apart from the main conversation.

Claude Cowork plugins can include subagents for this purpose. A subagent is a purpose-built assistant for a specific kind of work. Each one runs in its own context window, separate from the main session's, and comes with a custom system prompt, specific tool access, and independent permissions.

Those properties line up with what the research lead asked for. The custom system prompt carries the helper's instructions, the tool access and permissions set what it can use, and the separate context window keeps its material apart. Subagents are one of three things a plugin can bundle, alongside skills and connectors.